# Two Breakpoint Patterns Compared: Shared System Prompt and Multi-Turn Conversation

Claude API prompt caching reuses a prompt prefix up to a breakpoint, which is a block carrying `cache_control`. Two common placements differ in what they mark and in which requests benefit.

| | Shared system prompt | Multi-turn conversation |
|---|---|---|
| Situation | Many requests use one large system prompt | One conversation grows turn by turn |
| Marked block | Last system text block | Last content block of the most recently appended turn |
| Cached content | Tools and system together | The entire prior conversation prefix |

## Shared system prompt

A translation service that sends the same long style guide with every request marks the end of `system`:

```json
"system": [
  {"type": "text", "text": "<style guide>", "cache_control": {"type": "ephemeral"}}
]
```

One marker is enough even when the request has tools. Rendering runs `tools` -> `system` -> `messages`, so any tools already lie inside the prefix that ends at the last system block.

## Multi-turn conversation

A tutoring app that resends its history with each new question marks the newest turn:

```json
// Last content block of the last user turn
messages[-1].content[-1].cache_control = {"type": "ephemeral"}
```

Every subsequent request then reuses all of the conversation that came before. The breakpoints set on earlier turns remain valid read points, which means hits build up incrementally over the life of the conversation.

The first marker stays on the same block from request to request. The second is set again on each newly appended turn.